**Two colleagues, two kinds of usage metering**

Priya and Tomás sit next to each other and both use Claude Code. Priya sometimes sees a notice that she has hit a limit, while Tomás never does and watches a bill instead. She suspects that he has a different edition of the tool with different abilities.

He doesn't. In Claude Code, the sign-in method decides how usage is metered, and nothing else changes with it. Priya signed in with a Claude Enterprise seat, so she draws on a pool of usage included in her organization's plan. Tomás uses an API key, so his account is billed per token, pay-as-you-go.

Apart from the metering, Claude Code behaves identically for both of them. When usage looks different between two people, the first thing to compare is how each of them signed in.